**Q: I've searched everywhere for a way to make the Spend Limits API return just the Claude Enterprise users who've almost used up their allowance. Did I miss a flag?**

You didn't miss anything, because no server-side filter exists for that ratio. Fetch rows from `GET /v1/organizations/spend_limits/effective`, each of which has the cap as `amount` next to `period_to_date_spend`, and do the comparison in your own code. For every member with a positive cap, compute `period_to_date_spend / amount` and flag results at or above the threshold you choose, for example 80 percent. A `"0"` cap (included usage only) counts as already at the limit, and `null` means unlimited. To shrink the list first, find the top spenders with the Usage and Cost Analytics API cost endpoint and request limits for those user IDs.